On Tuesday a solar-installation company plans to ship a slimmer version of its Claude API design assistant: the wiring handbook leaves the system prompt and becomes something the model looks up. Installers, however, have quotes open in chats that began last week. Changes of this kind, called progressive disclosure, edit `system` or `tools`. Where the harness (the code that builds each request) can tell old conversations from new ones, the change should apply to new conversations only, while open chats keep their original `system` and `tools`. If the harness cannot separate them, every conversation in flight pays when the change deploys: its prompt cache restarts and, on models that run the preserved-thinking check, thinking blocks in its history become invalid. The team's report on the change should state that cost.